**Q: My retry code treats 529 as "Anthropic is overloaded." That covers the Claude Code routine trigger too, right?**

No, the status code differs there. Claude Platform returns 529 for `overloaded_error`, but the Claude Code routine fire endpoint returns **503** for that same error type. This is the experimental endpoint `POST /v1/claude_code/routines/{routine_id}/fire`, which starts a new session from a routine (a saved prompt, repositories and connectors in Claude Code on the web).

A 503 `overloaded_error` means the service is temporarily overloaded, and you should retry after a short delay. Code that checks only for 529 will miss it, so add 503 for this endpoint or branch on the inner `type` of the error envelope:

```json
{"type": "error", "error": {"type": "overloaded_error", "message": "<string>"}}
```